Swapping one class name looked like the whole job. A crossword-publishing site generated clue drafts through Claude on Amazon Bedrock's `bedrock-runtime`, and its PHP developer, now targeting `bedrock-mantle`, planned to keep the setup line and rename only the class.

The setup line has to be rewritten too, because the Anthropic PHP SDK builds its two Bedrock clients in different ways. The old one, `Anthropic\Bedrock\Client` for the `InvokeModel` API, comes from a static constructor, either `::fromEnvironment()` or `::withCredentials()`. The `bedrock-mantle` client is instantiated with `new`, and the region goes in a named argument called `awsRegion`:

```php
use Anthropic\Bedrock\MantleClient;

$client = new MantleClient(awsRegion: $region);
```

Here `$region` holds the AWS region that the site uses.